**Q: My director wants business answers from our Claude Code telemetry, not raw counters. Has anyone written up how to get there?**

Yes. Kashyap Coimbatore Murali's guide "A quickstart to measuring the return on your Claude Code investment," in Anthropic's claude-code-monitoring-guide repository on GitHub, works through five sample business questions in pseudocode. It asks what the ROI on Claude Code is per developer, how developer tenure correlates with effective usage, whether to switch from pay-as-you-go to subscription plans, where developers are getting stuck, and how Claude Code affects MTTR (mean time to resolution) for bug fixes. Each answer draws on Claude Code's OpenTelemetry data, in some cases joined with outside data such as tenure records or Jira bugs. The guide notes that its metrics and examples come from limited sample data and hypothetical scenarios.